`compact_20260112` is the edit type that turns on threshold compaction (beta) in the Claude Messages API. Adding it to the `context_management.edits` list opts a request in to automatic summarization of older context at a token trigger; the feature isn't on by default there. The request also sends the `compact-2026-01-12` beta header. In the Python SDK:

```python
client = anthropic.Anthropic()
response = client.beta.messages.create(
    betas=["compact-2026-01-12"],
    model="claude-opus-5-6",
    max_tokens=16000,
    messages=[{"role": "user", "content": "Help me build a website"}],
    context_management={"edits": [{"type": "compact_20260112"}]},
)
```